# Comparison: startup runs and refresh runs of a Claude Code policy helper

A policy helper is an executable, configured under `policyHelper` in Claude Code managed settings, that computes an organization's policy. It can run at two moments, and a failure costs something different at each. Consider this `managed-settings.json`, which sets a 5-second timeout and a re-run every five minutes:

```json
{
  "policyHelper": {
    "path": "/usr/local/bin/claude-policy",
    "timeoutMs": 5000,
    "refreshIntervalMs": 300000
  }
}
```

| | Startup run | Background refresh |
| :- | :- | :- |
| When | Before the first prompt | Every `refreshIntervalMs` |
| Success | Output becomes the managed settings | Output replaces the previous managed settings, with no restart |
| Failure | Claude Code refuses to start | Claude Code keeps the existing policy |

Both kinds of run use the same `timeoutMs`, an integer in milliseconds with a default of `10000` and a minimum of `1000`. Exceeding it is treated like a non-zero exit.

Suppose the service behind the helper becomes slow and the helper now takes eight seconds. A developer with an open session keeps working under the last successful policy, and `/status` shows the failing refresh and its reason until one succeeds. A developer who launches Claude Code at that moment gets a refusal that names the `timeoutMs` limit. Under the default ten-second limit, both runs would have finished in time.

The startup refusal is deliberate. A helper that needs to survive outages should serve policy from its own cache and exit `0`.